Scores for a car-maintenance advice app on the Claude API shift by about three points between runs of identical code. Two tweaks are waiting: a softer greeting that the coding agent thought of, and a renamed service category that the app's owner explicitly requested. Each might add half a point.

That chance variation is the eval's noise floor. When hill-climbing, which means improving an app round by round against a fixed eval, a round belongs only to a change the eval can see, whether an analyzer subagent proposed it or it was written directly. An effect smaller than the noise floor gets kept or reverted largely by chance, so the greeting is skipped. The renamed category is the exception: a fix the user asked for by name still gets its round, and that round's status message says the result is expected to land inside the noise floor.